**Why would I put `env -u ...` in front of `docker compose`? A colleague's runbook for our self-hosted Claude Managed Agents server does it on every line.**

It keeps your shell's variables from replacing the gateway settings. When the server reaches a model gateway through the default provider, `ANTHROPIC_BASE_URL` and the credential (`ANTHROPIC_API_KEY` or `ANTHROPIC_AUTH_TOKEN`) belong in `.env`, not in your shell. On Docker Compose, values in your shell override the ones in `.env`. If your terminal already has `ANTHROPIC_API_KEY` set for other work, that value wins. The `env -u` prefix unsets the shell's copies for that command:

```bash
env -u ANTHROPIC_BASE_URL -u ANTHROPIC_API_KEY -u ANTHROPIC_AUTH_TOKEN docker compose up -d
```

Your colleague is right to repeat it: the prefix goes in front of each `docker compose` command.